**We track model retirements in a calendar. Does Claude Models on Google Cloud (Anthropic managed) need its own set of entries?**

One calendar covers both. Claude Models on Google Cloud (Anthropic managed) follows the Claude API's lifecycle schedule and has no separate deprecation dates, so the dates on the Model deprecations page are the ones to track. Model IDs are shared as well: the string you pass as `model` on the Claude API, for example `claude-opus-5-6` for Claude Opus 5.6, is the string you pass here.

One entry needs attention already. Claude Opus 4.5, with the ID `claude-opus-4-5-20251101`, is still offered on Claude Models on Google Cloud (Anthropic managed), but it's marked deprecated. If anything of yours calls it, look up its dates in the Claude API schedule.